Seven days, two days and 30 days are the limits that govern how long open records mark a machine as down in Claude for Manufacturing, an Anthropic plugin. When the newest export shows an open stop, the machine stays marked until good output is reported at least 7 days later. When it shows an open repair order, good output at least two days later clears it; a machine with no output rows is held for 30 days instead. These rules feed the `down` line written by `pulse_compute.py` in the morning-plant-pulse skill.